`web_search_20260318`, the latest of three web search tool versions on Claude Platform, adds response inclusion control for agentic workflows. It retains dynamic filtering, in which Claude 4.6 and later models or Claude Mythos Preview filter search results with code before they reach the context window. A Python Messages API request selects it like this:

```python
tools=[{"type": "web_search_20260318", "name": "web_search"}]
```

As with `web_search_20260209`, it is by default ineligible for Legacy ZDR, EFS ZDR (both Zero Data Retention terms) and HIPAA readiness.